Long research conversations in Kwame's Ruby app pile up the model's earlier reasoning, and he has written a helper that strips it out by hand. Separately, he wants control over how that reasoning is displayed, without depending on a beta.

The Anthropic Ruby SDK (anthropic-sdk-ruby) covers both needs, in two releases. Version 1.13.0 (2025-10-29) added the ability to clear thinking in context management, which addresses the job his helper does. Context management features themselves had arrived a month earlier, in version 1.10.0 (2025-09-29).

The thinking display setting became generally available in version 1.24.0 (2026-03-16). Kwame can clear thinking from 1.13.0 onward, but the generally available display setting requires 1.24.0, so that is the version to target for both.